**Prompting Claude for hard problems and decisions**

Troubleshooting a complex problem, reaching a decision, thinking critically and looking at a question from multiple perspectives are tasks where the way Claude works toward an answer matters. For these, it is particularly valuable to write out the steps Claude should take, so that it thinks through different options and considerations before responding. That prompting approach goes by the name process steps.